An engineer at a legal technology startup is drawing the architecture for an agent that will work on clients' case files. Before estimating the project, he wants to know which controls come with the toolkit and where the agent can run. Anthropic's Claude for legal teams page answers under the heading "Configured for sensitive data." It says Claude can be run in sandboxed containers, and that three controls are built into the SDK: network controls, credential isolation, and audit logging. His diagram can therefore place Claude inside a sandboxed container and mark those three items as supplied by the SDK. The same page names the API and the Agent SDK as the ways to embed Claude into a legal platform or product like his.